**`read_only: true` and what the Claude Tag API permits**

`read_only` is a Boolean in every domain entry that the Claude Tag API returns for a Bundle. When it is `true`, the entry can still be read, for example with `GET /domains/{domain_id}`. Both `POST /domains/{domain_id}` and `DELETE /domains/{domain_id}` fail on such an entry, with status `400` and the error code `domain_read_only`. Java and PHP name the field `readOnly`, and C# and Go name it `ReadOnly`. The Claude Tag API is in beta, and access is limited to Claude Enterprise organizations.